**Draft and revision: a first agent identity block**

An operator of a self-hosted Claude Managed Agents server wants one internal receiver to get agent tokens, the signed tokens that the server issues when agent identity is on. The first draft of the settings file reads:

```yaml
agent_identity:
  token_lifetime: 30m
  direct:
    audiences:
      - audience: https://tickets.example.com
        urls:
          - https://tickets.example.com/mcp
```

The `direct.audiences` entry is correct. It pairs an `audience` URL with `urls`, the URL prefixes of that receiver's MCP servers, and it sits in the file because the setting has no environment variable. The draft has three other faults.

First, any agent identity setting turns the feature on, and the server then needs `agent_identity.issuer`. This `https://` URL has no default, and it becomes the `iss` claim of each token.

Second, no signing key is named. The server needs exactly one of three options. `key_file` takes the path of a PEM private key. `key_secret` takes the name of a secret in your secret manager, written without `secret_store.prefix`. `kms_key` takes a `provider` and a `key`, which is the key's ARN for `aws_kms` or the resource name of one key version for `gcp_kms`.

Third, `30m` is above the `15m` maximum for `token_lifetime`, the time from `iat` to `exp`. The minimum is `limits.mcp_call_timeout` plus `1m`, and the default is `5m`.

The revision:

```yaml
agent_identity:
  issuer: https://agents.example.com
  key_file: /etc/cma/signing-key.pem
  token_lifetime: 10m
  direct:
    audiences:
      - audience: https://tickets.example.com
        urls:
          - https://tickets.example.com/mcp
```

The value `10m` is valid only if `limits.mcp_call_timeout` is `9m` or less. Each token that is sent stays valid until its `exp`.